# How to run Remote Control sessions with one settings file and a fixed folder

`claude remote-control` is the Claude Code command that starts Remote Control sessions, which a client then connects to. Claude Code 2.1.321 (November 9, 2026) changed how those sessions are configured.

**1. Pass a shared settings file.** That release added the `--settings <file>` option to the command. The file applies to every session the command starts.

```bash
claude remote-control --settings ./remote-settings.json
```

**2. Restart after each edit.** If `remote-settings.json` changes while the command is running, no new session starts until you restart `claude remote-control`. When new sessions stop appearing right after someone touched the file, stop the command and run it again.

**3. Get the folder right at the start.** Version 2.1.321 also made Remote Control sessions keep the folder they were started in. A connected client lost the ability to move a session to another folder, so work in a different folder calls for a session started there.

**4. Don't assume all file edits behave alike.** The same release treated another kind of edit in the opposite way. Headless sessions, which run without an interactive terminal, were changed to reload mods (extensions loaded into Claude Code) in `.claude/skills` when their files change. To turn that reloading off, set this environment variable:

```bash
export CLAUDE_CODE_PLUGIN_DIR_WATCH=0
```

An edited mod file is picked up by a headless session unless that variable is `0`, whereas an edited `--settings` file holds back new Remote Control sessions until the restart.